The estate-and-tax-brief skill of Anthropic's Claude for Financial Advisors plugin treats estate, beneficiary and meeting-note data as confidential and tells Claude to include only what the review needs. The same restraint applies to the CRM follow-up tasks drafted from the brief's flags. A task carries only what the follow-up requires, and a sensitive detail, such as a health matter, is named by its category.